**Q: I'm going to pick "Bring what you can" so all my Claude stuff carries over to the company account. Anything to watch for?**

Yes: that option doesn't carry everything over. When you move a personal Claude account (Free, Pro, Max or Ultra) to a Team or Enterprise organization and choose to use the organization only, "Bring what you can" leaves out, for example, custom skills, Claude Docs and your connected apps. Those are examples, so other things may not move either.

After the move, your personal account closes and will be deleted, per Anthropic's data retention practices. If you rely on items that don't move, you can instead keep both accounts and switch between them from your account menu.